MCP servers, the components of the Model Context Protocol (MCP) that expose tools, prompts and resources for an outside service, can be written by anyone. Service providers often make their own official MCP implementations. AWS, as a hypothetical example, might release an official MCP server that contains tools for its various services.